To get an argument map that tracks the real content of a set of papers, and not a generic account of the field, give Claude as much of each paper as possible: the abstract, the claims it makes, and the works it cites. This material goes into the conversation as an attachment. Either the papers or one consolidated notes file, a PDF for instance, meets the context requirement when asking Claude to map a literature review.